`--stop-timeout` sets how many seconds Docker waits after the stop signal before sending SIGKILL; the default is 10. For a self-hosted Claude Managed Agents (beta) worker, use 60, or 210 for a Python worker, so it can end an in-flight tool call and upload changed memory files.

```bash
docker run --stop-timeout 60 <worker-image>
docker run --stop-timeout 210 <python-worker-image>
```

Under an orchestrator, give the termination grace period the same number of seconds.